**Q: Writing a thin PHP wrapper around Claude Managed Agents. Do update, version listing and archive identify the agent in a consistent way?**

They do. Each of the three takes the agent ID as its first positional argument, so your wrapper can pass the stored ID the same way every time:

```php
$client->beta->agents->update(
    $agent->id,
    version: $agent->version,
    system: 'You are a helpful coding agent.',
);
$client->beta->agents->versions->list($agent->id);
$client->beta->agents->archive($agent->id);
```

What follows the ID differs. `update` is shown with named arguments for the version and the field being changed, and a change produces a new version of the agent. Listing and archiving are called with the ID alone. Listing sits one level deeper, under `versions`.